Token Weather, a Claude Code mod in the anthropics/claude-code-playground repository, draws a band above the prompt showing how full the context window is. The percentage in that band is a share of the full context window. Claude Code's own "context used" notice measures something different: it counts against the auto-compact point, which is lower than the full window. The two figures can therefore disagree. During the mod's testing, Token Weather read 81% at a moment when the notice read 90%.